**Q: I've used attribution tools for years. My impression is that Omega Point's Claude connector stops at attribution and screening, with no stress testing or hedging help. Correct?**

That impression is mistaken. Omega Point lists a group of capabilities for its Claude connector under the label "Deeper analysis," and the group has four items: historical stress tests, a factor hedge finder, earned-vs-bought analysis and risk-model evaluation. Stress testing is there in its historical form, and hedging is addressed through the factor hedge finder. These four sit alongside the connector's intraday positioning, performance and risk attribution, Brinson attribution, stock move explainer and security screening.